A sales director points Claude at his whole team's territory, and one kind of change turns up far more accounts than fit in a report. He wants to know whether he is seeing everything.

He is seeing at most the top 50 rows per query. The watchlist skill in the Common Room plugin adds `"recordCount"` to each query's properties to get the total, then fetches up to 50 rows sorted by the lead score the seller uses for accounts. The score is the sort key because Organization can't sort by date. Without a score, Claude says the rows aren't ranked.

When more rows match, Claude says how many were left out and offers to narrow the watchlist to one segment or only the accounts the seller owns. The report's "No change" count is omitted when any query hit the 50-row cap.